# Before and after: porting a Claude snippet to a Java 8 codebase

Anthropic's Java SDK examples are written as JDK 25 compact source files, with a bare `void main()` and output through `IO.println()`. That style belongs to the examples only. The SDK itself supports Java 8 and later, offers both synchronous and asynchronous operations, and assembles requests with builders. A Gradle build pulls it in with `implementation("com.anthropic:anthropic-java:3.27.0")`.

**Before (JDK 25 style):**

```java
void main() {
    AnthropicClient client = AnthropicOkHttpClient.fromEnv();

    MessageCreateParams params = MessageCreateParams.builder()
        .maxTokens(1024L)
        .addUserMessage("Hello, Claude")
        .model(Model.CLAUDE_OPUS_5_6)
        .build();

    Message message = client.messages().create(params);

    message.content().forEach(contentBlock ->
        contentBlock.text().ifPresent(textBlock -> IO.println(textBlock.text())));
}
```

**After (earlier JDKs):**

```java
public class Greeter {
    public static void main(String[] args) {
        AnthropicClient client = AnthropicOkHttpClient.fromEnv();

        MessageCreateParams params = MessageCreateParams.builder()
            .maxTokens(1024L)
            .addUserMessage("Hello, Claude")
            .model(Model.CLAUDE_OPUS_5_6)
            .build();

        Message message = client.messages().create(params);

        message.content().forEach(contentBlock ->
            contentBlock.text().ifPresent(textBlock -> System.out.println(textBlock.text())));
    }
}
```

Imports are omitted from both listings.

**What changed.** There are two edits. The body moved into `public static void main(String[] args)` inside a class, and `IO.println(...)` became `System.out.println(...)`.

**What stayed.** Every API call is the same on all supported JDKs. The program still obtains a client from `fromEnv()`, builds a `MessageCreateParams`, sends it with `client.messages().create(params)`, and walks the `content()` of the `Message` that comes back.

**What not to simplify while porting.** The last statement calls `text()` twice, and both calls do work. The first, on `contentBlock`, is paired with `ifPresent`, so the inner lambda runs only for a content block that holds a text block. The second, on `textBlock`, yields the words to print.